On delivery to an Anthropic telemetry destination, the API adds a per-signal path such as `/v1/traces` to a registered base URL, unless the destination has `traces.endpoint_url` set. That base URL belongs to the destination's OTLP/HTTP endpoint. Terraform users can read it, in exactly the form it was registered, from the `endpoint_url` attribute of each item in the Anthropic Terraform provider's `anthropic_telemetry_destinations` data source.